**Starting a new Files integration without beta code**

The Files API itself is out of beta and needs no beta header, so a new project that only stores, references and removes files has no reason to touch beta code in an Anthropic SDK. Those ordinary calls go through the stable namespace, which is `client.files` in Python. Only a feature that is in beta, such as filtering by `scope_id` under a Managed Agents beta header, calls for supplying that feature's beta name and switching to the beta namespace, `client.beta.files`.